**Claude Code toast: `stopped · type a message to continue`**

This toast appears when you have stopped a turn, for example with Esc, and a mod then tried to start work on its own. Claude Code didn't let it, and there is nothing to fix. Once you send your next message, mods are able to start work again, and some of that work comes back without any action from you. If what you expected from the mod doesn't return, ask for it again or run the mod's command again.